**Where is the Security posture page in claude.ai?**

*Looking for Security posture in claude.ai. I clicked the item with that name and landed on something called Security Center. Wrong page?*

You are on the right page. In claude.ai, the menu item is labeled **Security posture** and sits under **Organization settings**, while the page that it opens carries the heading **Security Center**. Both names refer to the same place. The direct address is https://claude.ai/admin-settings/security-center, which uses the heading's wording instead of the menu item's wording.